Arranging several videos in a meeting window built with Custom UI mode of the Zoom Meeting SDK for Windows involves no per-video windows. One Direct3D surface holds them all, and the SDK's compositor places each video texture at a rectangle inside the container. These logical regions are the video elements, Active and Normal among them, and the method that supplies the rectangle to the compositor is `SetPos(RECT)`.